**Questions and answers about sharing voice data with Anthropic from Claude**

**Claude asked whether Anthropic can use my voice chat data. What is this?**
In Claude for iOS and Android, that prompt appears after your first voice conversation. It's the opt-in for sharing recordings of voice mode conversations and dictated prompts, which Anthropic uses to help improve voice mode and dictation. The option is available on Free, Pro, Max, and Ultra plans. It isn't available on Team and Enterprise plans or to organizations with zero data retention (ZDR).

**Do I have to accept?**
No. "Allow" opts you in, and "Not now" leaves sharing off. Sharing is off unless you turn it on.

**Who can open a recording I share?**
Access is denied by default. Only approved people and systems can open a recording, and each access is logged.

**Is the audio encrypted?**
Yes, at two stages. It's encrypted on the way from the Claude app to Anthropic's servers. After it's saved, each recording and its transcript is encrypted with its own key.

**Can I get a copy of what I shared?**
Yes. Export your Claude data, and the download includes any recordings you've shared.

**I turned off "Allow us to use your voice data." Are my earlier recordings gone?**
No. Turning off that setting stops new recordings from being shared, and it leaves previously shared ones in place. To remove them, tap "Delete shared recordings."